"Should this go in the main config or in its own file?" asks Priya, a release manager whose Claude Code plugin started with one small automatic check and now has many.

Those checks are hooks, and the `hooks` field of the plugin's `plugin.json` manifest accepts two forms. One is a string path to a JSON file, with `"./hooks/hooks.json"` as the default. The other is an object holding the configuration inline.

The plugin-dev manifest reference recommends choosing by size. Simple plugins, with under 50 lines of configuration, can keep it inline. Complex plugins should use an external JSON file. Where there are multiple hook sets, it advises separate files for different contexts. Priya's configuration has passed 50 lines, so she moves it out and references the file:

```json
{
  "hooks": "./config/hooks.json"
}
```